Sending an end customer's `uprof_` ID to Claude in the wrong spot can leave it unread. On Amazon Bedrock the request body is the correct location, not a header. On `/v1/chat/completions` the reverse applies: a body field named `user_profile_id` has no effect. Claude Managed Agents sessions don't use these user profile IDs at all. For the chat completions endpoint, the place to put the ID is the `anthropic-user-profile-id` header.